**Name of the long-document helper in each language**

*I work in C# and a teammate uses PHP. Searching Anthropic's legal summarization examples for `summarize_long_document` only gets us Python. What's it called for us?*

The helper is an example function that splits a document into 20,000-character chunks, has Claude summarize each chunk, and merges the results. Its spelling changes by language:

| Language | Long-document function | Single-pass function it builds on |
| --- | --- | --- |
| Python | `summarize_long_document()` | `summarize_document()` |
| TypeScript, Go, Java | `summarizeLongDocument()` | `summarizeDocument()` |
| PHP | `$summarizeLongDocument()` | `$summarizeDocument()` |
| C# | `SummarizeLongDocument()` | `SummarizeDocument()` |

You want `SummarizeLongDocument()`, and your teammate wants `$summarizeLongDocument()`, with the leading dollar sign. In Python, the call takes the extracted text and the list of details to pull out:

```python
long_summary = summarize_long_document(document_text, details_to_extract)
```